**I read that the service behind the Claude Messages API was moved from Python to Rust, with Claude involved in the rewrite. Is that accurate?**

It is. The service that handles every Claude Messages API request was migrated from Python to Rust, and Claude was directed through the rewrite by human engineers. Two of the engineers behind it are Arvin Aminpour and Bharat Mediratta.

Anthropic features the project in a piece titled "Migrating the Messages API from Python to Rust," in which Aminpour and Mediratta discuss how they directed Claude through what is described as a large-scale Rust rewrite. The migrated service is a central one, since all Messages API requests pass through it.